**The panel renders, but Claude never touches it**

A contractor named Wen delivers a shift-planning MCP App, an interactive UI from an MCP server, to a client. The planner displays correctly in Claude. When Wen asks Claude to add a shift, though, no approval prompt appears and nothing runs.

Adding a shift depends on an app tool, a tool registered in the app's view (its rendered UI). Wen first rules out known causes of Claude finding no tools in the view. One is asking for the change in the same message that opened the app. Another is passing `app.registerTool` an `inputSchema` that isn't a schema object.

If none of the causes applies, the client's organization may not have access to app tools, which aren't available everywhere. The rest of the view continues to work in such an organization, so Wen keeps the planner usable without app tools.